Slack, not only Anthropic, can be the reason a channel setup request gets throttled in the beta Claude Tag API for Claude Enterprise organizations: it can limit the setup request's channel lookup. The other trigger is an organization going over a Claude Tag API rate limit. Either way the status is `429` and the handling is identical. Wait, then resend, taking the number of seconds to wait from the `retry-after` response header.